Femi maintains a mobile app's backend and wants to prove that sign-in tokens carry the right contents and stop working once their time is up, without making a test wait around.

Anthropic's guide "Scaling agentic coding across your organization" shows how in its sample JWT tests. To check a generated access token, the test decodes it with the secret and the `HS256` algorithm, then asserts the `user_id`, `type` and `exp` claims:

```python
decoded = jwt.decode(token, "test_secret", algorithms=["HS256"])
assert decoded['user_id'] == user_id
assert decoded['type'] == 'access'
assert 'exp' in decoded
```

For expiry, the test encodes a token whose `exp` is already one hour in the past and expects verification to report it invalid:

```python
payload = {
    'user_id': 1,
    'type': 'access',
    'exp': datetime.utcnow() - timedelta(hours=1)
}
expired_token = jwt.encode(payload, "test_secret", algorithm="HS256")
result = auth_system.verify_token(expired_token)
assert result['valid'] == False
assert result['error'] == 'Token expired'
```

Backdating `exp` removes any need to wait.